**Project plan: sequencing a Claude CMEK rollout on Google Cloud KMS**

A customer-managed encryption key (CMEK) rollout passes from a Claude administrator to a Google Cloud engineer and back. This plan orders the work by what each step needs from the one before.

*Milestone 1: name the Claude-side owner.* The required role follows the product. Claude Platform needs an Organization Admin, Claude Enterprise needs an Owner or Primary Owner, and Claude Models on Google Cloud (Anthropic managed) needs the `roles/claude.admin` IAM role.

*Milestone 2: deliver the organization ID.* The owner copies it from the Organization page in Claude Console settings, or from **Organization and access** under **Organization settings** in claude.ai. The engineer needs the UUID without its `org_` prefix and in lowercase, because it becomes part of the key's label: `anthropic-org-<ORGANIZATION_UUID>` with the value `true`.

*Milestone 3: build the key.* In either the Google Cloud console or the gcloud CLI, the engineer works through four stages:

1. Create or choose a key ring.
2. Create the key with the organization label.
3. Grant Anthropic's service account access to the key.
4. Get the key's full resource name.

*Milestone 4: return the resource name.* The fourth stage is one command:

```bash
gcloud kms keys describe <your-key-name> \
  --project=<your-project-id> \
  --location=<region> \
  --keyring=<your-keyring-name> \
  --format="value(name)"
```

Its output goes to whoever adds the key in Claude and has this shape:

```text
projects/<your-project-id>/locations/<region>/keyRings/<your-keyring-name>/cryptoKeys/<your-key-name>
```

*Option for teams that use Claude Code.* Claude Code can set the feature up when given this prompt:

```text
/claude-api help me configure a customer-managed encryption key with Google Cloud KMS
```